A fixed per-model prompt or tool set breaks preserved thinking even though each version never changes. The condition is that one Claude model prefix-checks another's `thinking` blocks, meaning it tests them against an unchanged preceding conversation. Such designs also make request diffs unreliable. With per-model prompts, comparing two requests can flag a pair that the API accepts and pass a pair that it rejects, so a diff result has to be confirmed against the API itself.